**The `/workflows` view and the task panel**

`/workflows` opens the view in Claude Code for managing a dynamic workflow run, the background execution of a script that orchestrates subagents, once it has started. The task panel below the input box offers a second route: expand the run's progress line there. After you stop a run, it remains listed in the task panel for as long as any process belonging to its agents is still alive. Stop it a second time and Claude Code signals those processes again.